# Comparing the Four Colors of the Midnight Galaxy Palette

The Midnight Galaxy theme, part of the theme-factory skill in Anthropic's anthropics/skills GitHub repository, has a palette of four colors. Each one pairs a name and a hex code with a stated role.

| Color | Hex code | Role as the theme file words it |
|---|---|---|
| Deep Purple | `#2b1e3e` | Rich dark base |
| Cosmic Blue | `#4a4e8f` | Mystical mid-tone |
| Lavender | `#a490c2` | Soft accent color |
| Silver | `#e6e6fa` | Light highlights and text |

Deep Purple and Silver hold opposite roles. The first, `#2b1e3e`, is the dark base, and the second, `#e6e6fa`, is the light color. Silver is also the only entry with two jobs, since it covers both highlights and text.

Cosmic Blue and Lavender are listed between those two, and their purposes differ. Cosmic Blue, `#4a4e8f`, is defined by its tone, as the palette's mystical mid-tone. Lavender, `#a490c2`, is defined by its use, as the soft accent.

The list of roles can also be read in reverse as a lookup. Someone who needs the base color for Midnight Galaxy wants Deep Purple, and someone who needs the text color wants Silver. The mid-tone is Cosmic Blue, and the accent is Lavender. All four values are recorded under the "Color Palette" heading of `skills/theme-factory/themes/midnight-galaxy.md`.